Step 5, "Output", of the `/tabular-review` skill in Anthropic's corporate-legal plugin writes the review table in three formats. Markdown is always produced, for in-session review. CSV is also always produced, as one file of values and a companion `_sources.csv` holding quotes and locations, an arrangement meant to keep the main file clean and the evidence trail complete. The third format is Excel (`.xlsx`) or Google Sheets, whichever the user works in, and the skill's instruction to Claude on that choice is "Ask; don't guess."